The client-side fallback middleware (beta, in the Claude SDKs, Messages API only) leaves `speed: "fast"` in place when it resends a refused request. That parameter selects fast mode, which a fallback model may lack. Since the middleware won't strip it for you, removing the setting is required for any fallback model without fast mode; otherwise the retry on that model can fail.